Whichever SPIFFE implementation issues your tokens, the pre-flight review for Claude API federation is identical. SPIRE users fetch a JWT-SVID (the workload's signed JWT) from SPIRE Agent, while others use their implementation's own CLI or Workload API client. After decoding the payload, look for the registered OIDC Discovery Provider URL, the workload's SPIFFE ID, and the value `https://api.anthropic.com`. The URL belongs in `iss`, the SPIFFE ID belongs in `sub`, and the Anthropic value must be contained in `aud`.